Reading the details of a citation in a Claude response starts with finding out which kind it is. The Anthropic C# SDK offers two ways. Code that handles several kinds can switch on the citation's `.Value`. Code after one kind can call the matching method: `TryPickCitationPageLocation`, `TryPickCitationCharLocation`, `TryPickCitationContentBlockLocation`, `TryPickCitationsWebSearchResultLocation` or `TryPickCitationsSearchResultLocation`. The unwrapping step exists because each item in `TextBlock.Citations` is a union named `TextCitation`.